**Q: So Anthropic's Deputy CISO isn't telling security teams to hold off on agents until they're completely safe, if I read him right? Also, where's the supporting documentation?**

You read him right. Jason Clinton closes "Zero risk isn't the job: a CISO's guide to agentic AI" with the line "Waiting for zero risk means waiting forever." He points out that the web is adversarial and models are evolving fast, and he argues that the organizations that learn to size and accept agentic risk now are the ones that get the advantage. Earlier in the guide he describes a CISO's job as making that risk legible and bounded. The controls, attestations and white papers behind the guide are at trust.anthropic.com.